**Decision Guide: Which Metrics Belong in a Comps Sheet?**

Anthropic's comps-analysis skill (market-researcher plugin, financial-services repository on GitHub) has Claude choose metrics for a comparable company analysis by first asking, "What question am I answering?" Four questions lead to four metric sets. EV stands for Enterprise Value, FCF for free cash flow and CAGR for compound annual growth rate.

| Question | Focus on | Skip |
|---|---|---|
| "Which company is undervalued?" | EV/Revenue, EV/EBITDA, P/E, Market Cap | Operational details, growth metrics |
| "Which company is most efficient?" | Gross Margin, EBITDA Margin, FCF Margin, Asset Turnover | Size metrics, absolute dollar amounts |
| "Which company is growing fastest?" | Revenue Growth %, EBITDA CAGR, User/Customer Growth | Margin metrics, leverage ratios |
| "Which is the best cash generator?" | FCF, FCF Margin, FCF Conversion, CapEx intensity | EBITDA, P/E ratios |

Once the question is settled, context decides which optional valuation metrics earn a column:

- A cash-focused analysis can add FCF Yield.
- Growth companies suit the PEG Ratio.
- Asset-heavy businesses suit Price/Book.
- A profitability comparison uses ROE/ROA.
- Trend analysis uses Revenue/EBITDA CAGR.
- Operational efficiency is measured by Asset Turnover, or Revenue/Assets.
- Capital structure analysis uses Debt/Equity.

The key principle is restraint: 3-5 core multiples that matter for the industry, rather than every metric that could be computed.

A final check is the skill's "5-10 Rule." Five operating metrics (Revenue, Growth and 2-3 margin or efficiency metrics) join five valuation metrics (Market Cap, EV and 3 multiples), making 10 columns in all. A sheet with more than 15 metrics, the skill warns, probably contains noise, and its instruction is to "Edit ruthlessly."